**Q: I'm charting how many people each Smart Report covers, using `resolved_population`, but it's missing on our company-wide reports. Is that a bug?**

No, that is expected. `resolved_population` is an optional number on the `claude_insights_report_triggered` activity in Claude's Compliance API feed (`GET /v1/compliance/activities`). It counts the accounts that the directory listed under the selected groups or attribute values at the moment the Smart Report, an aggregate analysis of organization usage, was triggered.

The field is left unset in two cases: when the report covers the whole organization, and when the event was recorded before the field existed. Keep in mind that the figure reflects the directory at trigger time, so read it as the count for that moment.